`traces.enabled`, in the Anthropic Terraform provider's `anthropic_beta_telemetry_destination` data source, is a read-only Boolean that states whether an OpenTelemetry destination receives traces. A false value does not wipe the destination's configuration: a destination whose `enabled` is false keeps its other settings. The attribute sits in the `traces` block next to `content_mode`, `endpoint_url` and `max_content_bytes`.